**Worked example: reading two computer tool use blocks from the Claude Messages API**

In the Claude Messages API, tool use blocks of the `computer` toolset have a common shape: `type`, `id`, `caller`, `input`, `name` and `toolset_name`. The two blocks below use illustrative `id` values and omit `caller` for brevity.

```json
{
  "type": "tool_use",
  "id": "example_1",
  "input": {"text": "ctrl+shift+Escape"},
  "name": "key",
  "toolset_name": "computer"
}
```

The `type` is `"tool_use"`, its default value, and the `id` fits the pattern `^[a-zA-Z0-9_-]+$`. The name `"key"` together with `toolset_name: "computer"` marks a `ComputerKeyToolUseBlock`, so `input` is a `ComputerKeyInput`. The action presses a key or key combination on the keyboard. Each "+" combines a modifier with the key, so this string means ctrl and shift with Escape. "ctrl+s" and "alt+Tab" are built the same way. Key names are case-insensitive, and "Escape" is one of the supported common names, along with "Return", "Tab", "Up", "Down", "Left", "Right", "Home", "End", "Page_Up", "Page_Down", "Delete" and "BackSpace".

```json
{
  "type": "tool_use",
  "id": "example_2",
  "input": {
    "start_coordinate": [50, 80],
    "coordinate": [50, 300],
    "text": "ctrl+shift"
  },
  "name": "left_click_drag",
  "toolset_name": "computer"
}
```

The second block, a `ComputerLeftClickDragToolUseBlock`, has the same outer fields with a different `name` and `input`. It also contains `text`, but the meaning changes. In `ComputerLeftClickDragInput`, `text` is optional and nullable, and it names a key combination to hold down during the drag, such as "ctrl", "shift" or "ctrl+shift".